How many tokens did we use, and what did they cost? A real estate listings company needs that answer for two groups: the Claude Console organization behind its property-description generator, and the Claude Enterprise organization its agents use. A developer starts reading about commits, active users, and connector adoption, and none of it is what accounting requested.

Those measures are product analytics, the subject of the Claude Code Analytics API and the Claude Enterprise Analytics API. For token usage and cost data, the Usage and Cost Analytics API is the right choice, and it serves both Claude Console and Claude Enterprise organizations. The developer can therefore learn one API for both groups. On the Enterprise side, an Analytics API key, meaning an Enterprise Admin API key with the `read:analytics` scope, works with it.